**Q: If I set `desktopMcpServersListScope` to `"off"`, the Claude desktop app stops checking user-added MCP servers completely, right?**

No, `"off"` doesn't disable all checking. This managed setting, which requires Claude Desktop v6.28899.2 or later, decides where the desktop app compares user-added MCP servers with your managed allowlist (`allowedMcpServers`) and denylist (`deniedMcpServers`). With `"off"`, the app still applies the denylist in local Code tab sessions and drops only the allowlist check. With `"code"`, which is also how an unset key behaves, it applies both lists in local Code tab sessions. Note too that `"off"` has placement rules, and when they aren't met Claude Desktop can read it as `"all"`.